**Structured outputs: the problem and the mechanism**

Applications and agents that run in production depend on correctly formatted data. Anthropic's rationale for structured outputs, a feature of the Claude Developer Platform, starts from this dependence: a single error in data formatting can cause cascading failures.

Structured outputs addresses the problem by holding the response to a structure that the developer defines. In its announcement of November 14, 2025, which introduced the feature in public beta for Claude Sonnet 4.5 and Claude Opus 4.1, Anthropic said that API responses always match the specified JSON schemas or tool definitions. The company describes this as a guarantee of the exact structure defined, and says that it comes without any impact on model performance.

The structure can be supplied in either of two ways. When the feature is used with JSON, the schema definition goes in the API request. When it is used with tools, the developer writes the tool specifications, and the model's output conforms to those tool definitions automatically.

Anthropic names two kinds of failure that developers can eliminate this way: schema-related parsing errors and failed tool calls. It says this holds whether the work is extracting data from images, orchestrating agents or integrating with external APIs.

The effects that Anthropic claims extend to the surrounding software. It lists reliable output, reduced retries and a simplified codebase, one that no longer needs failover logic or complex error handling.